`CLAUDE_CODE_PROCESS_WRAPPER` (Claude Code v2.1.208 or later, ignored on Windows) and the `processWrapper` setting (v2.1.210 or later) take the same format. For most launchers the value is the script's absolute path, and the launcher's own arguments can follow it:

```json
{
  "processWrapper": "/opt/corp/launcher --profile cc"
}
```

Claude Code parses the value as an argument list. Whitespace separates tokens, and double quotes group a token that contains spaces. A single quote is an ordinary character, so `'a b'` is two tokens.